**Which event shows a Claude Tag Bundle change**

An edit to a Claude Tag Bundle's instructions, repositories, or plugins appears in the Activity Feed as `ccr_agent_proxy_profile_updated`, since event names call a Bundle a proxy profile. Detaching a Bundle appears as `ccr_agent_proxy_profile_unbound`. For attachments, there is one event to look for: when a Bundle is attached through the Claude Tag API, a beta available only to Claude Enterprise organizations, the sole event recorded is `ccr_agent_proxy_profile_bound`.